An animation studio's pipeline engineer runs an agent that ports hundreds of render scripts to a new asset system. It works for hours, asks before deleting files, splits jobs among helper agents and writes a summary at the end. He is moving it to Claude Fable 5.2 and needs a list of what to review.

"Prompting Claude Fable 5.2", which also applies to Claude Mythos 5.2, supplies that list. It describes differences from earlier models in ten areas: effort calibration, finishing long tasks, approvals, code ownership, user-facing progress updates, subagent delegation, caution that builds up, prompts and harnesses designed for earlier models, final reports, and safeguard refusals.

His permission checks fall under approvals, his helper agents under subagent delegation, and his closing summary under final reports. The harness, meaning the control code around the model, was designed for an earlier model, so that topic applies too.